The next-best-action skill in the Zocks Advisor Intelligence plugin, listed in the Claude marketplace for financial advisors, performs a deep analysis of a single household. It names the one highest-value next action and proves why. Issues it considers include unused tax space, a closing Roth conversion window, RMD and IRMAA sequencing, and Social Security. The skill refuses to run if the Zocks MCP connection is missing.